"AI Fluency for creative work" on Claude Academy recommends that learners have an AI tool available so they can practice hands-on. The examples shown throughout the course use Claude.ai. That choice does not restrict participants, since any AI assistant will work for following along.